`aws-external-anthropic` serves as both the SigV4 service name and the IAM action namespace for Claude Platform on AWS, which also involves two STS actions. It replaces `bedrock-mantle` for that Amazon Bedrock integration and `bedrock` for `bedrock-runtime`. If you authenticate by API key, your Amazon Bedrock API key gives way to a new Claude Platform on AWS API key, along with the IAM permissions to use it.